**Reference: The Docfarm Plugin's Tools**

Docfarm is a Claude marketplace plugin (claude.com/marketplace/plugins/docfarm) for hosting, sharing, tracking and collaborating on anything built with AI, promoted with the line "Create with Claude, share with Docfarm." Its listing names 22 tools. They are grouped below by the kind of task that their names point to.

**Hosting, uploading, sharing and tracking (8 tools)**
- `host_html_content`
- `get_upload_url`
- `finalize_upload`
- `get_doc_url`
- `get_share_link`
- `get_doc_status`
- `get_tracking_snippet`
- `track_html_page`

**Editing and managing documents (8 tools)**
- `get_doc_html`
- `patch_doc`
- `patch_doc_batch`
- `list_docs`
- `rename_doc`
- `duplicate_doc`
- `delete_doc`
- `update_doc_settings`

**Collaboration (4 tools)**
- `invite_collaborator`
- `list_shared_with_me`
- `read_shared_doc`
- `propose_edit`

**Other (2 tools)**
- `draft_followup`
- `whats_possible`

Some names come in pairs that are easy to confuse. Docfarm has both `patch_doc` and `patch_doc_batch` among its editing tools, both `get_doc_url` and `get_share_link` among its sharing tools, and both `get_tracking_snippet` and `track_html_page` among its tracking tools. The upload names likewise form a pair, `get_upload_url` and `finalize_upload`. For listings there are two separate tools, `list_docs` in the management group and `list_shared_with_me` in the collaboration group.